The root-cause-capa skill belongs to Claude for Manufacturing, a plugin in Anthropic's claude-plugins-official repository on GitHub. When Claude uses it to investigate why a manufacturing problem happened, the skill's instruction is to return ranked candidate causes, each accompanied by the evidence that supports it and the evidence that contradicts it. The skill rules out presenting a single root cause as one unqualified answer.